An operations engineer at a language school added new response headers to the main page of the school's online classroom. Teachers still report that they cannot see the whole class at once. She is sure that the page itself carries the headers and wonders what she missed.

The page alone may not be enough. The partner-built Zoom plugin for Claude, in the anthropics/knowledge-work-plugins repository, has a SharedArrayBuffer debug checklist for the Zoom Meeting SDK for Web. It says to verify that the required headers are present on all relevant responses: HTML, JS and WASM. The headers in question are the COOP/COEP headers, which the plugin's reference says to serve so that `crossOriginIsolated` can become true.

She should therefore inspect the JS and WASM responses as well as the HTML one. She can then read `window.crossOriginIsolated` in the DevTools console, where SharedArrayBuffer-dependent features call for `true`.